**Field discovery in tres-settings-management**

The `tres-settings-management` skill in the TRES Finance plugin for Claude Code tells Claude not to rely on hardcoded field lists. Available fields and their types are to be discovered dynamically with the TRES MCP `introspect` tool, for example:

```
introspect("setOrganizationSettings")
```

Claude is told to introspect first when a user asks "what can I configure?" or when a field name or enum values need verifying.